You need two things to show that the beta Access Transparency transparency log grew from a checkpoint you saved at 1180 entries: the newest signed checkpoint, with its tree size, and the proof hashes that link the two. One Compliance API call returns both, as `checkpoint` and as `hashes` (base64, ordered per RFC 9162).

```bash
curl --fail-with-body -sS -G \
  "https://api.anthropic.com/v1/compliance/transparency_log/consistency" \
  --data-urlencode "from=1180" \
  -H "x-api-key: $ANTHROPIC_COMPLIANCE_ACCESS_KEY" \
  -H "anthropic-version: 2026-10-21"
```

The response object identifies itself with the `type` value `transparency_log_consistency_proof`.